**Q:** I put the Claude for Government policy under `HKEY_CURRENT_USER`, which should be good enough, yet Claude Code still offers claude.ai and Claude Console sign-in. Why?

**A:** A value under `HKEY_CURRENT_USER` does not turn on gateway sign-in. Seeing those two options instead of the **Cloud gateway** screen likely means the managed settings did not reach Claude Code. The causes are a wrong path, a Windows value under `HKEY_CURRENT_USER` or with another name, a misspelled key, or Claude Code already running. On Windows, use a `REG_SZ` value named `Settings` under `HKLM\SOFTWARE\Policies\ClaudeCode`, or the file `C:\Program Files\ClaudeCode\managed-settings.json`. On macOS and Linux, check that system's location. Then exit and restart Claude Code. Claude Code in Claude for Government is in early access.